Unlinking ends a linked billing (beta) connection between a Claude Console organization and a third-party app. A user with the Admin or Billing role can do it on the Linked platforms page, the app may offer a way to unlink from inside it, and the app's team can unlink from their side. However the link ends, the app shows as Unlinked on that page. Admin and Billing members usually get an email when the organization unlinks the app, but they may not get one when the app's team does.